**Q: Claude Code ignores a `.claude/skills` folder that's nested inside a subdirectory of my project, doesn't it? I figured I'd have to move those skills up.**

It doesn't ignore them. Claude Code 2.1.6 added automatic discovery of skills from nested `.claude/skills` directories. The discovery is tied to a condition: it applies when working with files in subdirectories. That means skills can stay in a nested `.claude/skills` directory and be found automatically when you work with files in subdirectories, with no need to relocate them to the top of the project.